**Q: A backtest is based on real historical data, so I figure I can post it on our public website like any other performance figure. Correct?**

That belief doesn't hold under the SEC compliance checklist in Anthropic's Claude for Financial Advisors plugin (rules as of July 2026). The checklist classes backtests, along with projections and targets, as hypothetical performance, which it says is generally prohibited for mass audiences. Hypothetical performance is allowed only with three things in place: (a) policies to ensure relevance to the audience's financial situation and objectives, (b) sufficient information to understand the criteria and assumptions, and (c) information on risks and limitations.